**Q: I assume Zoom QSS reports more than network stats, such as which client version and camera someone was using. Is that correct?**

Yes. Alongside its quality metrics, Zoom QSS (Quality of Service Subscription) provides a set of usage metrics, and both of those items are in it. The QSS monitoring use case in the partner-built Zoom plugin for Claude lists six:

- Device: the device type and model.
- Network: the network type and quality.
- Signaling Region: the connection region.
- Client Version: the Zoom client version.
- Audio I/O: audio device information.
- Video I/O: camera information.

The client version you asked about has its own metric, and the camera details come under Video I/O.